A water-treatment company bid on a city contract and lost. Its proposal explained a new filter design in detail. The bid manager assumes that, since no money changed hands, the proposal has nothing to do with patenting the filter.

The company's counsel finds otherwise in `/ip-legal:invention-intake`, a first-pass screening skill in the ip-legal plugin of Anthropic's claude-for-legal repository. According to the skill, the on-sale bar catches offers for sale of a product embodying the invention, not just completed sales, and an RFP (request for proposal) response describing the invention can trigger it. That is why the skill's bar-date screen asks about quotes, RFP responses and offers for sale. The bid's date matters: the skill marks a US offer for sale made more than 12 months ago 🔴 likely barred, because the 35 U.S.C. § 102(b) one-year grace period has run.